**A vanished attestation or an unrecognized combination**

Sometimes your newest stored activity is `attested`, `changed`, or `renewed`, the Compliance API's Security posture endpoint returns a `null` `attestation`, and none of the earlier decision-table rows explains it. Clearing is the likeliest cause. Keep a placeholder for the control, apart from stored activities, and raise one review, as row 15 of the daily check specifies. A pairing of activity and entry that no other row describes also gets one review, under row 17. Both rows carry the Look into verdict.